A manufacturing company's build script asks Claude Enterprise whether its large plugin repository would import cleanly. The script's HTTP client gives up after 60 seconds, and the team never sees an answer.

The script is calling marketplace validation in the Plugins API (Claude Enterprise only): `POST /v1/organizations/plugin_marketplaces/validate_repository` or `POST /v1/organizations/plugin_marketplaces/validate_archive`. A validation may run for as long as 120 seconds, so the client timeout should be well over 120 seconds. A shorter timeout can cut off a run that would have finished.

The longer wait also lets the script see when the server ran out of time. A validation that doesn't complete within 120 seconds returns a report with `manifest_error_code: "marketplace_validate_deadline_exceeded"`. The `manifest_error_code` field is set when nothing could be validated, so the script should treat that result as unchecked content.